**Q: How does Claude "see" and click around a graphical app through the Claude API? And whose machine is it clicking on?**

That capability is the computer use tool. Claude captures screenshots to see the interface, then issues mouse and keyboard commands to act on it. The tool fits tasks that require interacting with GUIs, web apps or other visual interfaces.

The machine depends on your deployment, because computer use can be client-side or server-side. In a self-hosted setup, you run the environment that Claude operates. In an Anthropic-hosted setup, Anthropic runs it. Either way, Claude works through the same means: screenshots for input, mouse and keyboard commands for action.